**Writing a small Java debug command that dumps what happened in a Claude Managed Agents session and exits. SSE feels like overkill. Is there a plain list call?**

There is. Polling is the alternative to streaming server-sent events: call `client.beta().sessions().events().list(session.id())` and iterate its `autoPager()`. Every event reports its kind through `event.type()`, which makes a readable label for a dump:

```java
for (var event : client.beta().sessions().events().list(session.id()).autoPager()) {
    System.out.println(event.type() + ": " + event);
}
```

No stream is opened here, so the loop needs no try-with-resources block around `streamStreaming`. The call belongs to the beta namespace of the Anthropic Java SDK, and it is the same listing that reconnect logic uses to read past events before tailing live ones.